An open-source maintainer, Lucas, keeps his bot in a busy community chat on Telegram. Forty people talk there, and he wants only himself and one co-maintainer to be able to get a response from it.

The Telegram plugin for Claude Code handles this with the per-group `allowFrom` array, found inside a group's entry in `~/.claude/channels/telegram/access.json`. It restricts triggers to the listed senders, identified by numeric user ID:

```jsonc
"groups": {
  "-1001654782309": {
    "requireMention": true,
    "allowFrom": ["412587349", "628194073"]
  }
}
```

An empty array means that any member can trigger the bot, still subject to `requireMention`, which when `true` limits responses to @mentions and replies. This array is separate from the top-level `allowFrom`, which lists who may send direct messages. Lucas can also set the restriction by command:

```
/telegram:access group add -1001654782309 --allow 412587349,628194073
```